Court bookings at a Manhattan tennis center peak on weekends, so the manager wants an agent's summary of open slots prepared on Friday at 8 PM local time. The developer already holds `client`, `agent` and `environment` objects in Python.

A scheduled deployment, a beta feature of Claude Managed Agents, makes the agent start its own session at that hour. One Python SDK call creates it:

```python
deployment = client.beta.deployments.create(
    name="Weekend court summary",
    agent=agent.id,
    environment_id=environment.id,
    initial_events=[
        {
            "type": "user.message",
            "content": [{"type": "text", "text": "Summarize open court slots for the weekend."}],
        },
    ],
    schedule={
        "type": "cron",
        "expression": "0 20 * * 5",
        "timezone": "America/New_York",
    },
)
```

The expression reads as minute 0, hour 20, day-of-week 5, interpreted in New York time. The `user.message` in `initial_events` tells each session what to do. The agent is passed through `agent`, and the environment through `environment_id`.